To learn where a Claude API application spends its tokens and have the cost levers applied in order, caching first, a developer can hand the job to Claude Code by typing `/claude-api cost-optimize`. That step comes before any search for savings. Afterward, with an evaluation available, moving into its directory and entering `/claude-api hillclimb` starts the hunt for a lower-cost configuration. Both commands belong to the Claude API skill.